A C# developer at a dental-appointment reminder service is porting a colleague's Python snippet that registers a client's bucket, and is unsure how to spell two of its fields. The snippet passes `user_profile_id` and `provider_config`.

Those names vary by SDK language in the external storage create call (`POST /v1/organizations/external_storage`) for Enterprise Frontier Safeguards (EFS) on Claude Platform:

| Language | User profile field | Provider field |
|---|---|---|
| Python | `user_profile_id` | `provider_config` |
| C# | `UserProfileID` | `ProviderConfig` |
| Go | `UserProfileID` | `ProviderConfig` |
| Java | `userProfileId` | `providerConfig` |
| PHP | `userProfileID` | `providerConfig` |

The C# port uses `UserProfileID` and `ProviderConfig`. Java and PHP share `providerConfig` but differ in the last letter of the profile field: `Id` in Java, `ID` in PHP. The profile field holds the client's user profile ID and can't be added after the bucket is connected.